Each time her company onboards engineers, IT administrator Chloe posts a chat message telling them which model to select in Claude Code. Half of them miss it, and she repeats the reminder every week.

Organization default models let her state the choice centrally. Claude Code 2.1.196 (June 29, 2026) added support for them: admins set the default in the org console, and it showed in `/model` as "Org default" (or "Role default") when the user had not picked a model.

Chloe sets the model once in the org console. A new engineer can confirm it by running:

```
/model
```

The label was tied to users who had made no choice of their own. Engineers who already picked a model themselves fall outside that condition, so Chloe should not expect the "Org default" label to describe their selection.